`/agents` is a command in the Abo Fles plugin for Claude, described in its marketplace listing as an agent gate. It shows or sets how many agents a task may start. The options are auto, where the number is sized by tier; N, a number that applies to this task; off; and ask again.

```
/agents
```